A developer at a logistics company faked his shipping MCP server for tests of a Claude Code plugin. He worries that the tests are unrealistic, since the real tools describe themselves and define their arguments, while his fake ones only return text.

Claude Code plugin evals, run with `claude plugin eval`, address this with an optional `_tools.json` file. It sits beside the tool files in the `mocks/<server>/` directory, where each `<tool>.md` answers one mocked MCP tool. The file holds a saved `tools/list` response from the real server.

```text
mocks/shipping/
  get_rate.md
  create_label.md
  _tools.json
```

With `_tools.json` in place, the mocked tools carry their real descriptions and input schemas. Without it, they get a permissive placeholder. He saves the real server's `tools/list` response into that file, while `get_rate.md` and `create_label.md` continue to supply the tool results.